**Q: What curl timeout do the cloud examples for Claude's Messages API use? Wondering if it varies by provider.**

It is the same in each. The curl examples of the beta Create a Message endpoint for Claude Platform on AWS, Google Cloud (both Anthropic managed and Google managed) and Microsoft Foundry all include this option:

```bash
--max-time 600
```

All four are non-streaming requests, with `"stream": false` in the JSON body. The `--max-time` flag is a curl timeout option, so it goes on the command line beside the `-H` header flags and not in the request body. The URL and authentication lines vary among these platforms, but the value `600` does not.